Carrying an old setup over to Claude Fable 5.2 unchanged has risks that Anthropic's testing exposed: certain instructions and interventions built for earlier models stopped working, others brought side effects, and some made runs more expensive. Check accumulated memories, notes, and rules; writing style rules; requests to think less; lines that treat an earlier answer as done; code that modifies past turns; displayed token budgets; and delegation instructions. Together these checks form the prompt and harness review for migration.